**`promptCacheTtl` and `subagentPromptCacheTtl` in a Claude apps gateway policy**

`promptCacheTtl: 1h` requests the one-hour prompt cache TTL for the main conversation instead of the default five minutes. The optional `subagentPromptCacheTtl` covers subagents, workflows, and background requests. Add them to the policy's existing `code`, `cli`, or `settings` block, then restart the gateway. Server and clients need Claude Code v2.1.242 or later.

```yaml
managed:
  policies:
    - match: {}
      cli:
        promptCacheTtl: 1h
        subagentPromptCacheTtl: 1h
```

Set them only if upstreams offer the one-hour TTL for every served model. A rejected TTL fails the request, and neither the gateway nor Claude Code retries at five minutes.